**`get_base64_encoded_image(image_path)`**

`get_base64_encoded_image` is a Python helper defined in the Claude Cookbook notebook "Best practices for using vision with Claude" (May 8, 2024). Given a path to a local image, it opens the file in binary mode, reads the bytes, encodes them with `base64.b64encode`, and decodes the result as UTF-8. The returned string goes in the `data` field of a base64 image block sent to Claude.

```python
import base64

def get_base64_encoded_image(image_path):
    with open(image_path, "rb") as image_file:
        binary_data = image_file.read()
        base_64_encoded_data = base64.b64encode(binary_data)
        base64_string = base_64_encoded_data.decode("utf-8")
        return base64_string
```